**Leading with the evaluation framework**

The bio-research plugin in Anthropic's knowledge-work-plugins repository contains a scientific-problem-selection skill, one part of which is "Skill 3: Optimization Function Selection". An optimization function here is the framework by which a project should be judged, expressed as two axes. Phase 9 of the skill, Communication Strategy, starts once a framework has been selected. It explains how a scientist leads with that framework in four settings: talks, papers, grants, and conversations with a principal investigator (PI) or committee.

In a talk, the frame belongs within the first 2 slides. Basic science opens with "The goal of this work is to understand [fundamental process X] in [general system Y]". Technology work begins "We're developing a technology that will enable [critical experiment X] for [community Y]". An application starts from "This invention addresses [problem X] affecting [N] people".

Papers are handled differently, because the abstract states the framework implicitly through word choice. The basic science words are "reveals," "demonstrates" and "shows that". For technology they are "enables," "provides" and "makes it possible to", and for application they are "solves," "addresses" and "improves."

Grants call for an explicit statement. In the Broader Impact section, the applicant names the evaluation framework, provides the two-axis assessment, and gives the project a score on each axis with evidence.

The fourth setting is an alignment conversation with the PI or committee. The scientist says they want to be aligned on how the work should be evaluated, names the framework, and gives a score for each of the two axes. They then ask whether the listener agrees or sees it differently, and explain the downstream implications.